In a university lab, instrument settings live in a web panel reached through a small bridge service that handles one command per exchange. The developer's workaround runs the first action Claude asks for and discards the others, which leaves calls unanswered and gets the next request rejected.

The browser use tool (`browser_toolset_20260801`) on the Claude API lets Claude return several member calls in one turn, called a batch action. For an executor limited to one call per round trip, the fitting setting is `disable_parallel_tool_use`, set to `true` inside the request's `tool_choice`. With it, Claude (`claude-opus-5` in this lab's setup) returns at most one member call per turn, so nothing has to be dropped.

The cost is more round trips: a click, a typed value and an Enter keypress that could have shared one turn now need separate turns.